Evaluating contract risk, assessing deal exposure and classifying issues by severity are tasks that the Legal plugin for Claude handles with a severity-by-likelihood framework. The framework comes with escalation criteria and serves to assess and classify legal risks. Among the skills shown in the plugin's marketplace listing, the one that applies it is `legal-risk-assessment`.